**What happens to audio from Claude's live translation**

*I opted in to sharing my voice recordings, so I assume Anthropic keeps the audio from live translation and trains on it?*

No on both counts. After what you and the other person say is converted to text, Anthropic deletes the audio, and that holds even if you've chosen to share your voice recordings. Live translation chats aren't used for training.

What remains is text: the conversation is saved in your chat history, which is why you should tell the other person about that before tapping "Start." This covers live translation, the shared-phone interpreting feature in beta on Pro, Max, and Ultra plans, in Claude for iOS (iPhone only) and Claude for Android.